After a long call with the outside firm running a contract dispute, an in-house counsel has changed his view of the case. He wants to write the new thinking down where the original account of the dispute is kept.

With the Litigation Counsel Plugin (`litigation-legal` in the anthropics/claude-for-legal GitHub repository), the place is `matter.md`, inside the matter's folder under `matters/`. This file holds the narrative intake, the theory and the posture. The `/matter-intake` command writes it at intake, and `/matter-close` appends to it. The `/matter-update` command is listed as a writer for the ledger `_log.yaml` and the event log `history.md`, but not for `matter.md`.

He can open `matter.md` and edit it directly, since the plugin permits hand edits for evolving theory and posture notes. That differs from `history.md` in the same folder, which is append-only in practice.